**Q: First time using Pinecone. I'm building a Claude agent that looks things up in my documents. How do I even connect to Pinecone from Python?**

You create a `Pinecone` client object and give it your API key. The Claude Cookbook tutorial "Claude RAG agents with LangChain v1", published March 14, 2024, did it this way with `pinecone-client` 3.1.0:

```python
from pinecone import Pinecone

PINECONE_API_KEY = "<YOUR_PINECONE_API_KEY>"
pc = Pinecone(api_key=PINECONE_API_KEY)
```

RAG (retrieval-augmented generation) means that the agent pulls knowledge from a store before answering. In that tutorial, Pinecone is the vector database that holds and queries the embeddings, Voyage AI produces the embeddings, and Claude is the LLM. The `pc` client is then used to list, create, describe and connect to indexes. The Pinecone key is separate from the Claude and Voyage AI keys, and the tutorial needs all three.